**Q: I assumed I'd pass the filename in a JSON body when deleting a file with Claude's Files API. How does the request know which file I mean?**

It identifies the file by ID, and that ID goes in the URL path. The Claude API's Delete File endpoint (listed in the beta API reference) is `DELETE /v1/files/{file_id}`, and it has exactly one path parameter: `file_id`, a string holding the ID of the File to delete. A path parameter is a value that you substitute into the URL itself.

A file ID looks like `file_011CNha8iCJcU1wXNR6q4V8w`. If you store it in a shell variable named `FILE_ID`, the URL becomes:

```
https://api.anthropic.com/v1/files/$FILE_ID
```